A team builds a market research assistant on Claude Managed Agents and starts sessions from three different services. To remember where each session lives, they keep a hand-edited table linking service names to workspaces, the divisions that separate an organization's API usage. The table drifts whenever someone swaps a key.

Reading the `anthropic-workspace-id` response header removes the need for that table. The header is not limited to the Messages API: the same accessors work on other Claude API endpoints, the Claude Managed Agents APIs among them. In the Python SDK, the Messages API version looks like this:

```python
client = anthropic.Anthropic()

response = client.messages.with_raw_response.create(
    model="claude-opus-5-6",
    max_tokens=1024,
    messages=[{"role": "user", "content": "Summarize e-bike market trends"}],
)
workspace_id = response.headers.get("anthropic-workspace-id")
```

Taking the header from the response that creates a session, and storing it with the session record, captures which workspace that session belongs to.